# Decision Guide: Filter or Group in the Claude Enterprise Usage Report

The legacy endpoint `GET /v1/organizations/analytics/usage_report` (Claude Enterprise plan) offers two ways to slice token usage. A filter narrows which usage is counted. A `group_by[]` dimension splits each time bucket into rows.

**You want one number per interval.** Omit `group_by[]`. No grouping is the default, and it gives a single total per bucket.

**You know which values matter.** Use a filter. Every array parameter accepts up to 100 items.

| Filter | Selects | Related `group_by[]` value |
|---|---|---|
| `models[]` | models; all by default | `model` |
| `products[]` | product surfaces; all by default | `product` |
| `slack_channel_ids[]` | usage originating from given Slack channels | `slack_channel_id` |
| `context_windows[]` | pricing tier `0-200k` or `200k-1M` | `context_window` |
| `speeds[]` | inference mode `fast` or `standard` | `speed` |
| `inference_geos[]` | region `global`, `us` or `not_available` | `inference_geo` |
| `user_ids[]` | users, by tagged user ID | none |

The region value `not_available` matches rows whose region is unset.

**You want to compare values side by side.** Group. Nine dimensions exist: the six in the table plus `claude_tag_category`, `claude_tag_user_id` and `rbac_group_id`. The two `claude_tag_` dimensions concern Claude Tag, which is Claude in Slack. More than one dimension can be used at once.

**The dimension has many distinct values.** Treat the grouped output as partial. A bucket carries rows for its top 100 groups only, and anything beyond that is absent with no remainder row. An organization with several hundred active Slack channels should not treat summed `slack_channel_id` rows as the bucket's total. When particular channels matter, naming them in `slack_channel_ids[]` restricts the request to those channels.